**`claude_project_id` and `claude_project_document_id` formats**

`claude_project_id` and `claude_project_document_id` are string fields on project-related activities in the Claude Compliance API (`GET /v1/compliance/activities`). `claude_project_id` identifies a Claude project with a tagged ID such as "claude_proj_01HX...". `claude_project_document_id` identifies a document in a project with a tagged ID such as "claude_proj_doc_01HX...". An abbreviated activity showing both fields:

```json
{
  "type": "claude_project_document_deleted",
  "claude_project_id": "claude_proj_01HX...",
  "claude_project_document_id": "claude_proj_doc_01HX..."
}
```